**When does a fallback model end up at standard speed?**

Three situations put a Claude API server-side fallback attempt (a refused request rerun on another model) at standard speed when its entry is silent about speed. The request never asked for fast mode, you lack fast mode on the fallback model, or that model's fast mode rate limit has been reached. In the remaining case the attempt both runs and bills as fast. The field that asks for this is `speed: "fast"` on the request, and a `speed` placed on the fallback entry takes priority over it.